Money amounts appear inside a daily Claude Code usage report, but none of them is a fee for retrieving the report. The `estimated_cost.amount` field gives the estimated cost of a Claude model's usage in cents USD, so `113` means $1.13. Asking for those numbers is free of charge, because Anthropic does not bill calls to the Claude Code Analytics API, the Admin API endpoint that serves them.